`/cd` moves a Claude Code session to another directory, and it is one way to get a skill that sets the `paths` field (its file patterns) to activate for files in a sibling git worktree. Starting Claude Code inside that worktree achieves the same thing. `/add-dir` needs one more step: after adding the worktree with it, you also have to ask Claude to `cd` into the worktree.